Three formats cover the metrics of a real estate or hospitality company in an Excel data pack. Currency format applies to Average Daily Rate (ADR), Revenue per Available Room (RevPAR) and Net Operating Income (NOI), which measure money. Percentage format applies to occupancy and cap rates, and plain number format applies to counts of rooms and square feet. These assignments come from datapack-builder, a skill that Anthropic publishes in the investment-banking plugin of its financial-services GitHub repository.